A Bedrock developer choosing Claude Mythos 5 and one choosing Claude Sonnet 5.6 end up on different listings if both want a summary followed by verbatim recent turns. Mythos 5 is listed for that feature, keep-tail compaction (beta), on plain Amazon Bedrock but not on bedrock-runtime. Sonnet 5.6 is in the opposite position, together with Claude Sonnet 4.6, Opus 5.6, Opus 4.6, Fable 5.2 and Mythos 5.2: these six are listed on Amazon Bedrock (bedrock-runtime), reached through the InvokeModel API, and missing from the plain listing.